The operations lead at a chain of veterinary clinics is onboarding six new front-desk staff. The know-how for handling appointment write-ups and follow-up notes lives mostly in the heads of two long-serving employees, and each clinic does things slightly differently.

Anthropic positions Agent Skills as an answer to this kind of problem. In its description, skills let a company package its procedures, best practices and institutional knowledge "so teams work consistently and new members get expert-level results from day one." That outcome is Anthropic's claim for the feature.

In practice the lead would gather what the veterans know and turn it into a skill, which is a folder with a SKILL.md file of Markdown instructions plus any reference files. She can describe the procedure and have Claude generate the folder structure, format the file and bundle her resources.